For a chemistry homework coach hosted on Claude Platform on AWS, the plan is thorough reasoning on the worked problem and lighter treatment of "check my units" replies. The developer has penciled in Claude Mythos 5.2 and asks whether it can change gears mid-conversation there.

The mechanism is per-message effort, in which a `system` message carries a new `output_config.effort` and the cached prefix still matches. On Claude Platform on AWS it is a Messages API beta for eight models: Claude Fable 5.2, Claude Fable 5.1, Claude Opus 5.6, Claude Opus 5.5, Claude Opus 5, Claude Sonnet 5.6, Claude Sonnet 5.5 and Claude Haiku 5.5. Neither Claude Mythos 5.2 nor Claude Mythos 5.1 appears on that list, so the coach needs one of the eight. Requests also need the `mid-conversation-output-config-2026-07-01` beta header.